**`tool_use_id` is not unique across Inference hooks `tool_result` blocks**

`tool_use_id` links a `tool_result` block to the `id` of its `tool_use` block, and in an Inference hooks transcript several results can share one value. The cause is async tools: an application may reply to a tool call immediately and send the tool's output later, once the conversation has moved past the call. The immediate reply and the late output each show up as a `tool_result` block. A Claude Enterprise organization's AI security server should expect more than one result for a call.